A food-truck owner types a request into a menu-writing app over a phone hotspot. The connection dies while `claude-haiku-5-5` is still streaming its first answer. The developer, who turned on turn resumption for situations like this, searches the partial stream for a token and finds none.

No token was lost. In Resumable Messages (beta, header `resumption-2026-10-08`), the resumption token arrives only at the end of a response. A turn's first request that loses its connection never reaches that point, so it can't be resumed. The app should handle the case with the error recovery steps for streaming messages.

A later request in the same turn is different. If a resuming request's response never arrives, the app already holds a token and sends the request again with it.